**A borrowed key makes the replay worthless**

Suppose a contractor resends a client's captured Claude Haiku 5.5 conversations using the contractor's own organization's credentials, hoping to learn which history edits invalidate thinking blocks. The Claude API does not diagnose a preserved-thinking capture sent from a different organization, so nothing is learned about the code that assembles the requests. The replay has to authenticate with a key belonging to the organization where the conversations were recorded, preferably a key or workspace set aside there for the purpose.